"Active (legacy)" is the lifecycle status that Anthropic lists for Claude Sonnet 4.6 (`claude-sonnet-4-6`). The model remains available, although Claude Sonnet 5.6 is the current Sonnet model. Retirement of Claude Sonnet 4.6 is given as not sooner than February 17, 2027, which is one year after its release on February 17, 2026. That date is a lower bound on retirement and not a fixed shutdown day.